A veteran geometry teacher has heard colleagues call AI brilliant and others call it useless. He tried asking it about medieval poetry, but since he knows little about the subject, he couldn't tell whether the answer was any good.

The "Testing the edges" exercise in Claude Academy's AI Fluency for K-12 Educators course fixes the flaw in his experiment. It tells educators to pick a topic they know cold, one where they can verify answers and would spot an error instantly. For him that might be triangle congruence. He opens a chat with Claude and runs three quick tests, jotting notes along the way: one for versatility, one for hallucination, and one for knowledge cutoff plus reasoning. The goal is a firsthand gut check of what AI does well and where it falls down, based on his own expertise.